The suffix `/.default` closes the token scope that a self-hosted Claude Managed Agents server requests when it authenticates to a model gateway with Microsoft Entra ID. What precedes it is the gateway app registration's application ID URI or application ID, and the result goes in `inference.credentials.azure.scope` (`CMA_INFERENCE__CREDENTIALS__AZURE__SCOPE`). A gateway that takes one long-lived key works differently: store the key in an environment variable, then write that variable's name in `inference.credentials.env.var` (`CMA_INFERENCE__CREDENTIALS__ENV__VAR`).

```yaml
inference:
  credentials:
    supplier: env
    env:
      var: TEAM_GATEWAY_KEY
```